**CodeRabbit, Ellipsis and Greptile**

CodeRabbit, Ellipsis and Greptile are AI code review tools in the Powered by Claude directory on claude.com. CodeRabbit delivers context-aware, automated reviews and claims to cut review time and bugs in half. Ellipsis reviews code, fixes bugs, tracks engineering productivity and automates workflows; it claims installation in over 67,000 repositories and an average 20% increase in engineering velocity. Greptile is a code review and repository analysis tool that helps developers understand large codebases through intelligent code search and analysis.